**Reference card: inputs for programmatic MCP tunnel token rotation**

Scope: MCP tunnels on Claude Platform (research preview), deployed with Docker Compose and programmatic access, where the `setup` service authenticates through Workload Identity Federation (WIF). Work from inside `mcp-tunnel/`.

**One file edit.** In `docker-compose.yaml`, increment the integer of the `setup` service's `--token-version` argument, such as `--token-version=1` becoming `--token-version=2`. Skip this and the setup binary refuses to rotate.

**Environment variables.**

| Variable | Value | When to set it |
|---|---|---|
| `ANTHROPIC_FEDERATION_RULE_ID` | `fdrl_...` | Every rotation |
| `ANTHROPIC_ORGANIZATION_ID` | your organization ID | Every rotation |
| `ANTHROPIC_IDENTITY_TOKEN` | an OIDC JWT | Every rotation, newly minted, because the install-time JWT will have expired |
| `TUNNEL_ID` | `tnl_...` | Only if you set it during install |
| `ANTHROPIC_WORKSPACE_ID` | `wrkspc_...` | If the federation rule is workspace-scoped |

**Example.** An install that supplied a tunnel ID and uses a workspace-scoped rule exports all five variables, and then runs the three closing commands:

```bash
export TUNNEL_ID=tnl_...
export ANTHROPIC_FEDERATION_RULE_ID=fdrl_...
export ANTHROPIC_ORGANIZATION_ID=00000000-0000-0000-0000-000000000000
export ANTHROPIC_WORKSPACE_ID=wrkspc_...
export ANTHROPIC_IDENTITY_TOKEN=...

docker compose run --rm setup
export TUNNEL_TOKEN=$(sudo cat data/tunnel-token)
docker compose up -d cloudflared
```

The first closing command re-runs the setup component, the second loads the token from `data/tunnel-token` into the shell, and the third restarts the `cloudflared` container with it.

**Cleanup.** No API token has to be revoked afterward, since the setup component authenticates with WIF.